**The long-lived Claude Code token is printed, not stored**

After you approve access in the browser, Claude Code's long-lived OAuth token appears in your terminal and is written nowhere else. Copying it is your job, as is assigning it to `CLAUDE_CODE_OAUTH_TOKEN` in each environment, such as a CI job or script, that should authenticate with it. The browser step is identical to the authorization you see with `/login`. The command that behaves this way is `claude setup-token`.